**Null for an optional string versus null for a nested object in the Anthropic Go SDK: same helper?**

There are two helpers, chosen by the field's type. Where the field is a `param.Opt[T]`, the wrapper used for most optional primitives, assign `param.Null[T]()`. Where the field is a struct `T`, assign `param.NullStruct[T]()`. Either one serializes as JSON `null`. A single function, `param.IsNull`, checks both kinds and returns true for each. In this illustration, `p` is a request struct whose `Name` is an optional string and whose `Point` is a struct:

```go
p.Name = param.Null[string]()
p.Point = param.NullStruct[Point]()

param.IsNull(p.Name)  // true
param.IsNull(p.Point) // true
```